**Q: The Atlas "Connect" screen shows me a bunch of language driver options and I'm a bit lost. What do I need to take from it for the Claude and MongoDB RAG cookbook?**

Only the cluster's URI, its connection string. The March 2024 Claude Cookbook tutorial needs nothing else from that screen to reach your MongoDB Atlas cluster. Copy the URI into Google Colab Secrets under the variable name `MONGO_URI`, or place it in a `.env` file or an equivalent. The notebook's Python code reads the Colab secret and prints a warning when the value is empty:

```python
from google.colab import userdata

mongo_uri = userdata.get("MONGO_URI")
if not mongo_uri:
    print("MONGO_URI not set in environment variables")
```